The admin panel of a website-migration agency has an "approve anyway" button, and a developer planned to show it whenever the agent's command gets blocked as dangerous. He also wrote code to restart the session after each block.

Neither piece fits how the `auto` permission policy behaves in Claude Managed Agents (beta, header `managed-agents-2026-04-01`). With `auto`, the server evaluates each call, and a call it rates high-risk is denied with no way for your client to override the decision. The agent gets an error tool result with `is_error` set to `true` and the content `Permission to use {tool_name} has been denied.` The session keeps running, so a restart is unnecessary.

The button belongs only on calls whose `evaluated_permission` is `"ask"`. If staff should decide on every call to a tool such as `bash`, configure `always_ask` on that tool.